Will anything start moving the instant the freeze is lifted? A developer at an event-planning company needs to know. Her venue-search agent has its own sessions and also serves as a subagent for a coordinator, an agent that delegates work to it. On a self-hosted Claude Managed Agents server, the answer depends on whose session it is.

After the unpause, each session that belongs to the venue-search agent sits still until it receives a message or the answer to an open call. The exception is a session in which a workflow run ends, because that can start a turn. A coordinator's session gives no such delay: it can run the agent's work immediately. She should be ready for delegated searches to resume as soon as `status.type` becomes `active`.